After a used-car price tracker switched on a beta option that lets one turn span several requests, its old code for continuing interrupted web searches began failing with HTTP 400. That code simply resends the earlier reply as an assistant message.

The option is Resumable Messages, in beta on the Claude Messages API, and it changes how a paused turn continues. The API returns `stop_reason` `pause_turn` when its server-side loop for server tools, such as web search, hits the iteration limit (default 10). Without Resumable Messages, sending the paused content back unchanged is the right step. When the request enables Resumable Messages, the continuation must use the paused response's resumption token. A continuation request that has the feature enabled but carries no token can return a 400 error, so the tracker's continuation code needs to send that token.